**We're a professional services firm, and I spend half my week asking colleagues whether anyone knows a certain prospect and then prepping for meetings. What would Claude actually be able to do for me if we connected Introhive?**

Both of those chores appear in Introhive's Claude marketplace listing. According to Introhive, the Introhive MCP Server lets Claude identify who knows a key prospect and generate meeting briefs. The listing names two further tasks: pinpointing at-risk accounts and surfacing cross-sell signals. It adds "and more" after these four, so Introhive does not present them as a complete list. Introhive also says that Claude can do this work within your team's everyday workflow, using real-time access to your firm's collective relationship network.